**Retrieved pages that contain images or media**

A retrieval system may return pages with pictures or other media along with their prose. Only the text can be packaged as a Claude API search result, because the `content` array of a `search_result` block is limited to entries of the form `{"type": "text", "text": "..."}`. A picture that Claude should also see can go into a Messages API user message as its own image block beside the search results. It cannot join them inside a `tool_result`, where all blocks must be search results once one is.